**"Configuration sync issue" banner in Claude Desktop, connected to Claude for Government. Did our profile break?**

Check the app version first. On Claude Desktop versions earlier than 1.34493.0, a Claude for Government session that has ended can surface as a **Configuration sync issue** banner. Versions earlier than 1.32352.0 also show the banner when they ask for the **Apply settings from your organization?** approval, and in that case it comes with this text:

```
bootstrap response is missing required field(s): inferenceGatewayBaseUrl
```

In both cases, update Claude Desktop to the latest version. After the update, have the user sign in again if the session ended, or answer the approval prompt if that was the trigger.